A runtime image for the `claude gateway` binary is one of the artifacts supplied for running Claude Gateway on Google Cloud, where the reference deployment uses Cloud Run or GKE. The file that defines this image is the `Dockerfile`, found in the `examples/gateway/gcp` directory of the anthropics/claude-code repository. It belongs to a working example that users should adapt for their own environment, since it is not a supported production deployment.